When a Claude for Government user can sign in and move around the portal but cannot send new messages, and a dot has appeared on the **Usage** tab, a personal limit is full. Either the 5-hour window or the 7-day window has hit 100%; both do not need to fill for this to happen. The pause on Claude access continues until the window that filled up resets.